Hitting Canva's quota partway through a campaign, with a `RATE_LIMIT_EXCEEDED` error and no clear way to recover, is what can happen when designs are generated without planning. To prevent it, Claude is instructed to total the work first, for example 8 Canva rows at 3 candidates each making 24 designs and about 120 API calls, and to ask whether to go ahead at the default of 3 candidates per row. Anthropic's canva-creator skill, in the small-business plugin, calls this a pre-flight budget.